# How to Show a Subagent's Answer as It Is Written

These steps apply to Claude Managed Agents multiagent sessions (beta, `managed-agents-2026-04-01`), in which a coordinator agent hands work to subagents that each run in a separate thread, an isolated event stream.

**1. Prompt the subagent to write before it reports.** Live previews cover plain assistant text only, so the prompt has to produce some. A line such as this expresses the required order:

```
Write your full answer as a normal message first. Only then send your report to the coordinator.
```

**2. Learn the thread id.** The session stream emits `session.thread_created` when a thread appears. Its `agent_name` tells you which agent it is, and its `session_thread_id` is the id you need next. The event also has `workflow_run_id`, which holds a run id if a dynamic workflow run owns the thread and is `null` in every other case.

**3. Connect to that thread's stream and opt in.** Thread streams accept `event_deltas[]`, the same parameter used on the session-level stream. With the brackets URL-encoded, the request is:

```
GET /v1/sessions/{sid}/threads/{tid}/stream?event_deltas%5B%5D=agent.message
```

**4. Give the connection its own accumulator.** An accumulator is the client-side state that assembles deltas into text. Use one for each connection, so watching three subagents means three streams and three accumulators.

**5. Leave the loop on `session.thread_status_idle`.** That event is the exit signal for a thread stream. Read its `stop_reason` on the way out, since the thread may be awaiting input or may have paused with `budget_reached` because the session's shared budget ran out.